**Message to the platform team: preparing mixed laptops for admin sign-in**

Hi all,

Those of you who will sign in to our Claude Console organization with the `org:admin` scope need the newest `ant` CLI. Please run `ant --version` and check it against the latest release on the GitHub releases page for `anthropics/anthropic-cli`. If yours is behind, pick the method that fits your machine.

*Linux, macOS or WSL.* The curl script covers all three:

```bash
curl -fsSL https://platform.claude.com/install/ant.sh | sh
```

*Windows.* You can run that same curl command inside Windows Subsystem for Linux (WSL). If you sign in there, run your code in WSL as well, so that it finds the sign-in.

*macOS with Homebrew.* Use `brew install anthropics/tap/ant`.

*From source.* This route needs Go 1.26.11 or later:

```bash
go install github.com/anthropics/anthropic-cli/v2/cmd/ant@latest
```

Go puts the binary in `$(go env GOPATH)/bin`. If that directory isn't on your `PATH` yet, add it with `export PATH="$PATH:$(go env GOPATH)/bin"`.

One thing may come up after installing. The usual admin sign-in is `ant auth login --profile admin --admin`, and it can fail with this message:

`This organization doesn't allow signing in without an API key`

If you see it, run the sign-in commands again and replace `--admin` with `--scope "org:admin"`:

```bash
ant auth login --profile admin --scope "org:admin"
```

The token you get this way is able to manage the organization, but it can't be used to call Claude.

Thanks,
Renée